Anders manages a corporate proxy that sits between developers and Amazon Bedrock. After a configuration change, Claude Code began failing with a complaint about an unexpected content-type on streaming responses, and it showed no retries. A developer asked whether retrying was broken.

It is working as designed in Claude Code v2.1.208 or later. An Amazon Bedrock streaming response that carries an unexpected content-type is one of the failures Claude Code deliberately does not retry. The reasoning is that a gateway or proxy is rewriting the response, and it would alter a second attempt in the same manner, so another try would gain nothing.

For Anders, the place to look is the gateway or proxy doing the rewriting. The no-retry behavior requires v2.1.208 or later.